**Q: We're scripting our PagerDuty setup. How do we create a service, and how do we list or change services afterwards?**

Create one with `POST /services`. The body, as given in the pagerduty-api reference in Anthropic's claude-tag-plugins repository, is a `service` object with this shape:

```
{"service":{"type":"service","name","description","escalation_policy":{...},
 "alert_creation":"create_alerts_and_incidents","incident_urgency_rule":{...},
 "auto_resolve_timeout","acknowledgement_timeout"}}
```

To list services, call `GET /services`. It accepts `query`, `team_ids[]`, `include[]` (`escalation_policies`, `teams`, `integrations`) and `sort_by` (`name` or `name:desc`). An individual service is at `/services/{id}`, which supports GET, PUT and DELETE for reading, updating and removing it.